**Credits versus the user's attention in QuickDesign**

About 12 credits buys another image attempt, a price the QuickDesign skill (anthropics/claude-plugins-community) considers cheap, whereas it treats the user's attention as costly. That comparison shapes what Claude does on finding a hallucinated hand or wrist, such as a six-finger grip or a floating hand, in a generated image. Before paging the user, Claude is told to use 1–2 silent regenerations, meaning unannounced retries, with Nano Banana 2 (Gemini 2.5 Flash Image).